**`user_profile_id` replaces the header on Amazon Bedrock**

`user_profile_id` is the request body field that ties a Claude request on Amazon Bedrock to an end customer's user profile. It goes at the top level of the body (`Converse` is the exception and nests it in `additionalModelRequestFields`):

```json
{
  "user_profile_id": "uprof_011CZkZCu8hGbp5mYRQgUmz9"
}
```

The field is needed because Bedrock doesn't read the `anthropic-user-profile-id` header. With the ID in that header and nowhere else, the request isn't attributed, and you shouldn't expect an error to point out the problem.